**Filtering a log stream down to simulator traffic**

Hana maintains the log pipeline at a mobile studio, where Claude Code events all land in one stream. She wants a routing rule that picks out the records from Claude Desktop's built-in iOS Simulator tools, and she needs to know which fields to match.

Those records are Claude Code's OpenTelemetry mobile simulator action event, `claude_code.host.mobile_simulator.action`, which needs Claude Code v2.1.213 or later. Along with all standard attributes, an ISO 8601 `event.timestamp` and the per-process ordering counter `event.sequence`, it carries:

- `event_origin`: `"sdk_host"`
- `event_origin_server`: `"ccd_session"`
- `sdk_host.device_platform`: `"ios"` for calls to the iOS Simulator tools
- `sdk_host.tool_name`: the tool that the call reached, written as `mcp__<server>__<tool>`, for example `"mcp__Claude_Code_iOS_Simulator__control"`

Hana can match on `sdk_host.device_platform` and then split the results by `sdk_host.tool_name`.